Microsoft Foundry belongs to a group of four platforms where parallel tool use, Claude calling multiple tools in one response, is listed for the Messages API alone. The other members are Amazon Bedrock, Amazon Bedrock (bedrock-runtime), and Claude Models on Google Cloud (Google managed). Managed Agents has no parallel tool use listing for these four; its beta entry covers the Claude API, Claude Platform on AWS, and Claude Models on Google Cloud (Anthropic managed).